A business school student writing about fast product launches needs an example with a clear timeline: how many people signed on, and how quickly.

Windsurf, the AI coding platform that pairs an IDE (Integrated Development Environment) with an agent called Cascade, provides two dated milestones in Anthropic's case study. Within two days of launch, Windsurf reached 10,000 users. By the end of week two, the number had climbed into the hundreds of thousands. The case study attributes this early adoption to integrating Claude, the model that powers Windsurf's IDE and Cascade. In her paper, the student should present that causal link as the case study's own attribution and give the week-two figure as "hundreds of thousands," which is how it was reported.